**We have a tumor and a matched normal from the same patient. Which tools should I ask nf-core/sarek to run for somatic mutations?**

For somatic calling on a tumor-normal pair, the sarek 3.7.1 reference in Anthropic's Bio-Research plugin uses `--tools mutect2,strelka,snpeff`. The full command is:

```bash
nextflow run nf-core/sarek -r 3.7.1 -profile docker \
    --input samplesheet.csv --outdir results --genome GRCh38 \
    --tools mutect2,strelka,snpeff
```

Two somatic callers are requested here, `mutect2` (GATK Mutect2) and `strelka` (Strelka2 somatic), along with `snpeff` for functional annotation. The other options choose the Docker profile, read the samples from `samplesheet.csv`, write to `results` and use the GRCh38 genome.